To cap and track Claude API spend through third-party platforms, a customer can assign a platform its own monthly spend limit or rely on a default applied to each platform, then check per-platform spend in Console. Ending the connection is also done in Console and is possible at any time. These customer controls belong to the Claude Platform's linked billing beta.